A rheumatologist's trial judges success by a pain score recorded at several visits, and a reviewer writes back that it is unclear what exactly is being measured. The fix lies in Section 9.4.2, Analysis of the Primary Efficacy Endpoint(s), of `FDA-Clinical-Protocol-Template.md`, an asset of the clinical-trial-protocol skill in Anthropic's anthropics/healthcare repository.

For each primary endpoint, the template asks investigators to define the measurement or observation and describe how it is calculated, if that is not readily apparent. It asks them to describe the scale, choosing among nominal/binary/categorical, ordinal and interval, and to state whether the endpoint is measured as a single endpoint/summary measure or as a repeated measure. The rheumatologist explains how the score is computed, names its scale and says how the visits enter the analysis. Should she add endpoints with the same analytic issues, the template lets her describe their statistical approach as a group.